**A zip made on Windows is refused**

Rosa, a systems technician at a school district, scripts her packaging with `Compress-Archive` in Windows PowerShell 5.1. The plugin's contents look right, yet the upload is rejected.

Paths inside a plugin zip uploaded to Claude for Government must use forward slashes. Windows PowerShell 5.1's `Compress-Archive` can write backslash paths, which the upload rejects. File Explorer's **Compress to ZIP file** writes forward slashes, so Rosa rebuilds the zip that way and hands it to the administrator, who drops it into **Add plugins** on the **Plugins** card.

Zipping the plugin folder wraps everything in one top folder, as does downloading a repository as a ZIP. That layout works as long as the plugin holds no other dot-prefixed files: only `.claude-plugin/` and a root `.mcp.json` are allowed, while `.gitignore`, `.DS_Store` and `__MACOSX/` are dropped automatically.